Editing the endpoint or headers of an OpenTelemetry destination, or creating a new destination for Claude API spans, takes more access than viewing one. Someone with the developer role in a Claude Console organization can see destinations, while adding and changing them requires the admin role. On Claude Platform on AWS, that person signs in to the Claude Console through the AWS Console.